An engineer at an education startup is writing the HTTP layer for a worksheet generator. The agent should produce a math worksheet, have it checked against a list of criteria, and revise it until it passes. While listing what requests must carry, he asks whether the feature needs an opt-in.

It does. This workflow is outcomes in Claude Managed Agents, where a grader scores the agent's work against a rubric. Outcomes are in beta, and the required beta header is `managed-agents-2026-04-01`.

The same value is needed when collecting the finished worksheet. Filtering the Files API list by `scope_id`, set to the session ID, requires that header on the list request. In the Python SDK he passes it explicitly through the `beta` namespace:

```python
files = client.beta.files.list(
    scope_id=session.id,
    betas=["managed-agents-2026-04-01"],
)
for file in files:
    print(file.id, file.filename)
```